The InvokeModel API, one of the two APIs on Amazon Bedrock's `bedrock-runtime` endpoint (Converse is the other), is the way in to Resumable Messages and to compaction on demand for Claude. Both features are in beta. Compaction on demand, which can summarize a conversation, carries an extra condition: it works only on supported models. InvokeModel reads betas from the `anthropic_beta` array in the request body, not from a header.